A small design agency sends its web traffic through a proxy service whose outbound address is shared with other customers. Its developer, who built a copywriting tool on the Claude API, wants to mark that one address as trusted and be done.

IP allowlisting (beta) needs the public addresses that traffic leaves from, and proxies belong among the networks to list. A shared proxy address carries a risk, though. Anthropic compares the request's public IP address with the list, so an attacker holding a leaked API key or a stolen sign-in could potentially use it through that same proxy.

The agency should weigh this before adding the entry. As a Claude Platform organization, it can also set a short key expiration or move to Workload Identity Federation, which uses short-lived tokens instead of keys. That is safer than allowlisting alone.